**Code review says my version loop is incomplete**

*My loop over a Claude Managed Agents agent's versions calls `Next()` and `Current()` and prints fine. The reviewer wrote "missing a step" with no explanation. Anthropic Go SDK, if it matters.*

The missing step is `iter.Err()`. The iterator returned by `client.Beta.Agents.Versions.ListAutoPaging` is used through three methods, each with its own place. `iter.Next()` is the loop condition, `iter.Current()` hands you one agent version inside the body, and `iter.Err()` goes after the loop to catch a failure. Skip the third and a listing that failed looks the same as one that finished.

```go
iter := client.Beta.Agents.Versions.ListAutoPaging(ctx, agent.ID, anthropic.BetaAgentVersionListParams{})
for iter.Next() {
    version := iter.Current()
    fmt.Println(version.Version)
}
if err := iter.Err(); err != nil {
    panic(err)
}
```